**From a business goal to a Snapchat Ads brief**

An advertiser who starts with a business goal and wants a Snapchat Ads campaign brief, complete with objective, ad-set optimization goal, KPI (key performance indicator) and landing experience, can use a plugin from the Claude marketplace on claude.com. The plugin is Snapchat Ads – Automations.app, and the skill that produces the brief is snapchat-ads-campaign-planning.